One regional brand in a hotel group's nightly security comparison has started returning "not found" every night, and the job pages the duty engineer each time. The job is the daily Security posture check on Anthropic's Compliance API, which compares attestation activities stored from the Activity Feed with the Security posture endpoint's current results.

An organization that has returned a 200 and then returns a 404 on several runs in a row needs a person once, not nightly. After that single escalation, and whatever the cause turns out to be, the job resolves that organization's unresolved mismatches and its placeholders (records that stand in for what the feed store or the response lacks) with no review. It keeps calling the endpoint for the organization. If a 200 comes back, it reopens those placeholders and mismatches.